**How to continue a paused web search in Python**

A Messages API request that gives Claude the web search server tool can come back with `stop_reason` equal to `pause_turn`. Web search runs inside a sampling loop on the API's side, and the value means that this loop used up its iterations. The cap is 10 per request by default. With the Anthropic Python SDK, and without the Resumable Messages beta, you continue by returning the assistant content:

```python
client = anthropic.Anthropic()

response = client.messages.create(
    model="claude-opus-5-6",
    max_tokens=4096,
    tools=[{"type": "web_search_20250305", "name": "web_search"}],
    messages=[{"role": "user", "content": "Search for latest AI news"}],
)

if response.stop_reason == "pause_turn":
    messages = [
        {"role": "user", "content": "Search for latest AI news"},
        {"role": "assistant", "content": response.content},
    ]
    continuation = client.messages.create(
        model="claude-opus-5-6",
        max_tokens=4096,
        messages=messages,
        tools=[{"type": "web_search_20250305", "name": "web_search"}],
    )
```

Three details in this code matter.

1. The original user message stays at the start of `messages`, because the earlier conversation is kept.
2. `response.content` goes in exactly as it arrived. Any `server_tool_use` block that lacks a result block is passed along with the rest, so do not filter the list.
3. The second call repeats the `web_search_20250305` tool definition from the first, and the list ends on the `assistant` message. No user message such as "continue" is added.

This example sends no container ID. If a paused response does include a `container`, as with the code execution tool, add its ID to the continuation request so that the files from the turn are kept.